# Decision guide: cursors and event IDs for an MCP Events server

Authors of a server for the MCP Events extension (SEP-3415, created 2026-10-05, Final; see the current specification for later changes) decide how much replay to offer. Three questions about the upstream system settle most of it.

**1. Does the upstream keep history?**

If it is push-only with no history, the server may return `cursor: null` and opt out. The extension does not mandate reliable, ordered delivery, so nothing has to be faked. If the upstream is durable, return a cursor, the value that a client uses to resume. At-least-once delivery with replay then becomes achievable.

**2. What position does the upstream expose?**

Cursors are opaque, so the encoding is the server's choice.

| Upstream | Possible cursor | Guarantee the server could give |
| - | - | - |
| Kafka topic | Partition offsets | Exactly-once within a partition |
| Database change-data-capture | LSNs | Causal ordering |
| Others | Sequence numbers, timestamps, composite positions | Whatever the server implements |

Replay is bounded only by the time floor `maxAgeMs`. That matches the time-anchored start that replayable systems share: `offsetsForTimes` in Kafka, `AT_TIMESTAMP` in Kinesis, `by_start_time` in JetStream, and seek-to-time in RabbitMQ, Pulsar and Pub/Sub. There is no count bound to implement. "The newest N" was left out because it is unclear which end it counts from, and because many upstreams cannot seek backward cheaply.

**3. Does the upstream have a stable identifier for each event?**

If so, use it. The server assigns `eventId`, which SHOULD be that stable upstream identifier, so a client can deduplicate when one event reaches it twice, for instance by webhook emit and by poll backfill. When the author provides no ID, and only then, a server SDK generates one.